**Doesn't the copy-editing pass in Clinical Trial Forecast fold the "Key findings" bullets into prose and strip out the equations?**

No, both stay. The copy-editing prompt in Anthropic's Clinical Trial Forecast skill tells Claude to keep the "Key findings" bullets, but to rewrite each of them as one full sentence of 18–30 words that carries its number and its reason. A finding therefore states the figure together with why it holds.

Equations, written between `$$ … $$` delimiters, are preserved too. The same instruction protects the rest of the structure: headings, heading levels, tables, figures and captions are all kept while the surrounding prose is reshaped.